**Operations plugin (Claude marketplace)**

Operations is a plugin listed in the Claude marketplace at claude.com/marketplace/plugins/operations-anthropics. Its listing describes it as "Operational workflows: KYC document parsing and rules-grid evaluation," where KYC stands for know your customer. The plugin includes two skills. The first, `kyc-doc-parse`, handles the document parsing, and the second, `kyc-rules`, handles the evaluation against a rules grid.